**How does SCIM tie into custom roles on Claude Enterprise?**

*We provision from our identity provider. Is there one setting that hooks it up to role-based permissions?*

There are two mechanisms, and they work together. The first is IdP group-to-role mapping, set in the role mappings table at Organization settings > Organization and access. It controls which built-in role a member gets when provisioned. Map your identity provider (IdP) groups to "Custom" there, and new members' access is automatically governed by custom role capabilities. The second is group sync, which pulls your IdP groups into Claude so you can assign them to custom roles. A caution on the first: if group mappings aren't already enabled, don't enable them during role setup, because members not assigned to mapped groups can lose access to your organization.